**Does time pressure make Claude Opus 5.5 get more exact-answer questions wrong?**

*New to this. My tasks have one right answer, so I'm nervous about hurrying the model.*

The relevant test is Humanity's Last Exam (HLE), a set of expert-written questions with exact answers. Anthropic gave a single Claude Opus 5.5 agent at `medium` effort on the Claude API a "time matters" sentence and an elapsed-time clock. The typical question took 14% less time at 9% lower cost.

The accuracy result depended on the grader. Judged by Claude Opus 5, the score showed no clear change: 0.9 points lower, with a 95% interval from 2.5 lower to 0.7 higher. Judged by Claude Opus 4.6 as a second grader, it was 1.9 points lower, with a 95% interval of 0.2 to 3.7 lower.